**`output_format` in the `anthropic` Python SDK 1.x**

`output_format` needs editing or leaving alone in the `anthropic` Python SDK 1.x depending on the value it receives. A raw dict, as in `output_format={...}`, must be rewritten as `output_config={"format": ...}` at every call site, and helper methods are included. The helper form that passes a model class, `output_format=Model`, is untouched by the upgrade from 0.x. The keyword arguments compare as follows:

```text
0.x raw dict:     output_format={...}
1.x raw dict:     output_config={"format": ...}

0.x model class:  output_format=Model
1.x model class:  output_format=Model
```